`anthropic-ingest` is the policy of the ingest IAM role, through which Anthropic writes retained data to a customer-held Amazon S3 bucket for Enterprise Frontier Safeguards (EFS). Its `WriteSlabAndMedia` statement covers `slab/`, `media/`, `safeguards-data/slab/` and `safeguards-data/media/` with these actions:

```hcl
Action = ["s3:PutObject", "s3:AbortMultipartUpload", "s3:ListMultipartUploadParts"]
```

Its `EncryptThroughS3` statement allows `kms:GenerateDataKey` and `kms:Decrypt` on the bucket's KMS key, with a `kms:ViaService` condition that restricts those calls to ones made through S3.